**If default routing won't retry a certain kind of refusal, can I force it by naming models explicitly?**

Not when the refusal's category is excluded from server-side fallback. The Claude API's safety classifier refusals carry a category, and some categories are barred from this beta feature whichever form of the `fallbacks` field you send.

With `"default"` (accepted under the `server-side-fallback-2026-07-01` header), a refusal in an excluded category stands as the response. With a list, the same refusal ends the chain: the API returns it and tries no further models. That holds whether the refusal came from the model you requested or from a fallback model partway down the list, so later entries can go unused even though they are valid.